Picking a model for a conversation that will be compacted while its recent thinking must still hold? Calling Anthropic's Claude API directly, the choices span five families: Fable (Claude Fable 5.1 and 5.2), Mythos (Claude Mythos 5.1 and 5.2), Opus (Claude Opus 5.5 and 5.6), Sonnet (Claude Sonnet 5.5 and 5.6), and Claude Haiku 5.5 alone for Haiku. That makes nine models with beta support, through the Messages API, for compaction and preserved thinking.